Warp, the agentic terminal company, served 800K monthly developers at the time of Anthropic's case study about it. The study also reported that users at 56% of the Fortune 500 were on Warp. Engineering teams named among those using the product included Ramp, Peloton and Docker.